Consider finding which employees went over budget when each person may have 100 or more expense line items. The records must be fetched, parsed and summed first, and only afterwards can a budget-lookup tool check whether those above the standard limit have a custom exception. One step depends on the outcome of another, the calls are numerous and the results are big. The Claude Cookbook used this scenario on November 24, 2025 to show the kind of workload that ideally suits Programmatic Tool Calling (PTC) on the Claude API, where Claude's own code calls the tools.